`order_by` chooses the sort field on the Claude API's beta Get Connector Usage endpoint (Claude Enterprise plan, `read:analytics` scope). Supported values are `connector_name` (the default), `distinct_user_count`, `read_call_count`, `unclassified_call_count` and `write_call_count`; an unsupported value returns 400. The three call-count fields, `read_call_count`, `write_call_count` and `unclassified_call_count`, also return 400 when the requested dates include a day before 2026-05-29.

```
GET /v1/organizations/analytics/connectors?date=2026-06-01&order_by=write_call_count
```